Someone who captures a signed MCP (Model Context Protocol) webhook delivery and resends it meets several barriers. Once 5 minutes have passed, the delivery falls outside the freshness window and is rejected. Deduplication catches a repeat of an identifier that was already seen. The challenge nonce from endpoint verification works only once and expires quickly. In SEP-3415, the Events extension (created 2026-10-05), the freshness check uses `webhook-timestamp` and deduplication uses `webhook-id`.